**Four places to check once the agent update succeeds**

A successful model update doesn't finish a migration in Claude Managed Agents (beta). Go through what else uses the agent. Does any code request a fixed agent version? Does a schedule start its sessions? Does another agent name it in a list? Each of those stays on the old version until moved. Does session creation code choose its own model? It needs the new model and settings. In platform terms, these are version pins, scheduled deployments, listing agents, and model overrides.